A conflict inside a Low confidence section of generated brand guidelines is treated as High Priority by Tribe AI's Brand Voice plugin for Claude Cowork. A gap in a Low confidence section ranks one step down at Medium Priority, and a minor inconsistency in a Medium confidence section ranks Low Priority. The plugin's confidence scoring methodology records each of these as an open question, and each must carry a recommendation whose confirmation would lift that section's confidence score.